Good standing of the producing account is one condition for reusing another account's thinking block. If that account has lost its good standing, the Claude API can omit the block; the request goes through and the model replies without that reasoning. The behavior covers requests to Claude Fable and Claude Mythos models, Claude Opus 5, Claude Opus 5.6, Claude Opus 5.5, Claude Sonnet 5.6, Claude Sonnet 5.5 and Claude Haiku 5.5. It concerns the block's origin, so repairing history edits has no bearing on it.